**I changed a marketplace's default installation setting with the Claude Enterprise Plugins API. Many plugins inherit it, but the Activity Feed shows a single event. Did the rest get dropped?**

Nothing was dropped. Changing the default installation setting, which plugins in the marketplace can inherit to determine who can use them, writes exactly one `marketplace_updated` event to the Compliance API Activity Feed.

No per-plugin events follow, even though the organization-wide value does change for every plugin that inherits the default. If you keep your own copy of plugin access and refresh it only on per-plugin events, it will go stale here. Treat `marketplace_updated` as a reason to re-read the plugins in that marketplace.